**I'm fairly new to the Anthropic Java SDK. My program starts a few async requests, closes the client, and then some futures fail with `RejectedExecutionException`. What am I doing wrong?**

You're closing the client while calls are still running. Version 3.12.0 of the Anthropic Java SDK (2026-11-20) changed what happens at shutdown: an async call that is still in flight when the client is closed fails with `RejectedExecutionException`. The change arrived in the same release that moved async requests and their chained callbacks to a dedicated pool of up to 64 threads and added the `completionExecutor` option.

To get your results, wait for the outstanding futures to finish and close the client afterwards. If you shut down on purpose with requests pending, expect this exception on those calls and handle it.